Is there a beta flag to set before putting a system-role entry into a Claude API conversation? No. Access depends entirely on which model the request uses: a supporting model accepts the entry, and an unsupported one returns a 400 saying `role 'system' is not supported on this model`. Python code using the Anthropic SDK therefore keeps calling the regular `client.messages.create` and appends `{"role": "system", "content": ...}` after a user message. The feature's name is mid-conversation system messages, and it is described as model-gated for this reason.